How many files Claude reads in Claude Code, the tools it uses, how much it verifies its work, and how far it gets through a multi-step task before it checks back with the user all depend on one setting. The same setting also influences how long Claude thinks, but thinking time is only part of it. Lydia Hallie's "Choosing a Claude model and effort level in Claude Code" (July 7, 2026) identifies this control over Claude's total work on a request as the effort level.